**I pasted a vendor agreement into Claude and typed "review this." Is that enough, or should I be telling it more?**

Tell it more. Claude needs three things for a good contract review: the contract, your business context, and the parts of the deal that worry you. The context is what lets Claude work out which terms matter most in your situation. A useful opening looks like this: "I'm reviewing a vendor services agreement for our marketing automation platform. We're a Series B startup with limited budget flexibility." Follow that with your concerns, such as getting locked into something you can't exit, keeping ownership of your data and of work you pay for, or being able to adjust or leave if things don't work out.